# Worked example: from a request log back to Anthropic TypeScript SDK methods

A developer inherits a service that uses the Anthropic TypeScript SDK and has a log of its outgoing requests, with IDs replaced by placeholders. The task is to name the method on the SDK client, `client`, that corresponds to each line.

```
1  GET   /v1/models
2  GET   /v1/models/{model_id}
3  POST  /v1/messages/count_tokens
4  POST  /v1/messages
5  GET   /v1/messages/batches/{message_batch_id}/results
6  GET   /v1/files/{file_id}
7  GET   /v1/files/{file_id}/content
```

Lines 1 and 2 belong to the models namespace. The first corresponds to `client.models.list({ ...params })`, with a `ModelInfosPage` as its result. The second names a single model, so it is `client.models.retrieve(modelID, { ...params })`, which gives a `ModelInfo`.

Line 3 is the token counting endpoint. The snake_case path segment `count_tokens` appears in TypeScript as the camelCase method `client.messages.countTokens({ ...params })`, and the return type is `MessageTokensCount`.

For line 4, the method mapped to POST /v1/messages is `client.messages.create({ ...params })`, which returns a `Message`. While searching the code, the developer should also recognize `client.messages.stream(body, options?)`, the method in the same namespace that returns a `MessageStream`.

The `/results` suffix on line 5 identifies `client.messages.batches.results(messageBatchID, { ...params })`. It reads the results of a message batch and is typed as `MessageBatchIndividualResponse`.

Lines 6 and 7 differ only by the `/content` suffix, and that suffix decides the method. Without it, the request is `client.files.retrieveMetadata(fileID, { ...params })`, which returns `FileMetadata`. With it, the request is `client.files.download(fileID, { ...params })`, which returns the file's content as a `Response`.